**`state`, `iss`, `error`: a three-part checklist**

`state`, `iss` and `error` are the callback parameters that a back end inspects in Sign in with Claude (beta), and it inspects them in exactly that sequence on every callback. The callback is the redirect from `auth.claude.com` to the app's redirect URI.

1. `state` must equal the value stored when the sign-in began.
2. `iss` must name the expected issuer.
3. `error` must be absent for the sign-in to continue.

A missing or mismatched `state` or `iss` ends the flow. The app then redirects to an error page, which removes the authorization code from the address bar.